**One internal ID, two possible entities**

A single internal ID can belong both to an account and to an entity that is not an account. For that reason, whenever Claude looks up accounts while building Tres Finance ERP rules, entries of type `subsidiary`, `netsuite_class` and `netsuite_department` are always filtered out. The instruction to drop these non-account types appears in the technical reference of the tres-erp-rule-suggestions skill, part of the TRES Finance plugin.